**Choosing the model that new Claude Code sessions start on**

To have every new Claude Code session open on the same model, a Claude Enterprise administrator sets the organization default model in the organization's admin settings. This applies to members who sign in through claude.ai or the Anthropic API, not to sessions on Amazon Bedrock, Google Cloud's Agent Platform, Microsoft Foundry, or Claude Platform on AWS. Setting it doesn't stop anyone from changing models afterward. An administrator who wants members brought back to the default turns on the override, and one who wants to narrow the selectable models uses organization model restrictions.